# Hooks in the Claude Agent SDK

An agent built with the Claude Agent SDK, in Python or TypeScript, runs a loop: Claude evaluates the prompt, requests tool calls, receives the results and repeats until it produces a response with no tool calls. The SDK moves through these turns without handing control back to your code. Hooks are the way to act in the middle of that cycle. A hook is a callback that fires at a specific point in the loop, for example before a tool runs, after a tool returns, or when the agent finishes.

Two hooks surround every tool call. `PreToolUse` fires before the tool executes, which makes it the usual place to validate the tool's inputs or to block a dangerous command. `PostToolUse` fires after the tool returns, and developers commonly use it to audit outputs or to trigger side effects.

A hook can do more than observe, because hooks are able to short-circuit the loop. When a `PreToolUse` hook rejects a tool call, the tool does not execute, and Claude receives the rejection message in place of a tool result. If Claude requests a `Bash` command that your hook refuses, the command never runs and the refusal is what goes back to Claude.

Where hooks run matters for long sessions. They execute in your application process and not inside the agent's context window, so they don't consume context. An auditing callback on `PostToolUse` can fire after dozens of tool calls without the callback taking up any of that window.